**An empty log, or a log with errors in it**

Two developers on a museum audio-guide project are testing their own encryption key with Claude Platform in different clouds. One finds no record of the key being used. The other, on AWS, finds entries marked as errors and suspects a broken setup.

Both are looking in the right place. With customer-managed encryption keys (CMEK), the cloud's audit log can record every operation Anthropic performs with the key, such as wrapping or unwrapping the data keys that encrypt stored data.

For the empty log, the thing to check is whether logging is on. With some providers you have to turn it on yourself, and the CMEK setup page for that provider lists this as a prerequisite. For the AWS case, some AWS CloudTrail entries are expected errors, so an error entry alone doesn't prove that something is misconfigured.